Lena is a freelance developer starting a journaling app for macOS 27. She wants Claude available through Apple's Foundation Models framework, and her project can't see any Claude types yet.

She needs to add Claude for Foundation Models, the beta Swift package `ClaudeForFoundationModels`, which requires Xcode 27 (beta). In `Package.swift`, it goes under `dependencies`:

```swift
dependencies: [
  .package(url: "https://github.com/anthropics/ClaudeForFoundationModels.git", from: "0.1.0")
]
```

If she prefers Xcode's menus, she chooses File ▸ Add Package Dependencies… and enters the same repository URL.

Two steps remain after either route. Lena adds `ClaudeForFoundationModels` to her target's dependencies, and she imports it alongside Apple's framework:

```swift
import FoundationModels
import ClaudeForFoundationModels
```

The package's APIs may change before general availability.